# Change request template: enabling API keys for sensitive actions in Claude Console

Fill in this form before asking an admin to let API keys perform sensitive actions, the Claude Admin API requests that can change access, weaken an organization's protections or move its data.

**Justification (select at least one)**

- [ ] The tool has no way to send an access token.
- [ ] An automated job has to manage admins: invite one, grant the admin role, or change or remove one.

If neither box applies, send an access token with the `org:admin` scope and withdraw the request. For the second box, a personal key or service account key can manage admins only if its linked account is also an admin.

**Change to make**

An admin opens the Claude Console's Security page, https://platform.claude.com/settings/security, and turns on **Allow API keys to perform sensitive actions**.

**Risk acknowledged by the requester**

- [ ] With the toggle on, a person who finds a leaked key can perform these actions as well.
- [ ] Deleting the key afterward may not be enough. Someone who used a leaked Console Admin API key to invite themselves as an admin keeps their place in the organization when the key is deleted.

**Record of the change**

The Compliance API's Activity Feed logs changes to this toggle. A reviewer finds them as an `api_key_sensitive_actions_enabled` update within `claude_organization_settings_updated`.

**Exit condition**

Name the tool or job that depends on the exception and what would end that dependency. When nothing needs the setting any longer, the admin turns it off on the same page.